**I ported my agent from Python to TypeScript, added `ENABLE_TOOL_SEARCH` under `env`, and my other environment variables vanished. Why?**

The two Claude Agent SDK languages treat the `env` option of `query()` differently. That option is the right place for `ENABLE_TOOL_SEARCH`, the variable that controls on-demand tool loading. In Python, `env` is merged on top of the inherited environment, so this is enough:

```python
env={"ENABLE_TOOL_SEARCH": "auto:5"}
```

In TypeScript, `env` replaces the subprocess environment entirely, which explains the missing variables. Spread `...process.env` to keep them:

```typescript
env: {
  ...process.env,
  ENABLE_TOOL_SEARCH: "auto:5"
}
```

The value `auto:5` activates tool search when deferrable definitions reach 5% of the context window.